An evaluation harness for a mountain weather briefing service runs the same "what changed overnight?" question against every Fable and Mythos model that the team can access. The engineer needs to know which rows of the test matrix can include live internet lookups, and on which provider.

The web search tool is supported on `claude-fable-5-2`, `claude-fable-5-1` and `claude-fable-5`, and on `claude-mythos-5-2`, `claude-mythos-5-1`, `claude-mythos-5` and `claude-mythos-preview`. All seven rows can add the tool to the Messages API request:

```python
tools=[{"type": "web_search_20250305", "name": "web_search"}]
```

The Claude Mythos Preview row has a platform condition. For that model, web search is supported on the Claude API, Claude Models on Google Cloud (Google managed) and Microsoft Foundry. The Google-managed and Microsoft Foundry listings cover only the basic `web_search_20250305` version shown above.